**In the Zoom Video SDK for Web, audio and screen sharing both live on the media stream, right? I don't need a separate client for them?**

Correct. Both go through the Stream returned by `client.getMediaStream()`, which you get after joining. Audio starts with `startAudio()`, and `muteAudio()` and `unmuteAudio()` control muting. Sharing your own screen begins with `startShareScreen(canvas)` and ends with `stopShareScreen()`. Watching someone else's share is a different call, which takes a canvas and that user's ID:

```javascript
client.getMediaStream().startAudio()
client.getMediaStream().startShareScreen(canvas)
client.getMediaStream().startShareView(canvas, userId)
```